Eager to show progress, a customer support director proposes that every agent must hold at least twenty Claude chats a week, with team rankings posted each Friday. The company's Claude Enterprise admin advises against it. Adoption numbers in Claude Enterprise analytics, such as chats per active member, active members by group and connector use, are diagnostics that show where to look. None of them is a target to manage. Once a diagnostic becomes a quota, members optimize for the number instead of the work. The admin suggests using the figure differently: if chats per active member is low among agents, check whether their surfaces and connectors match their workflows. To learn what the usage delivers, pair the signals with the outcomes of the support work itself.